**How to make your first Claude Academy enrollments request in Python**

This procedure lists enrollments (each one a member's record in a Claude Academy course) through the Admin API with the Python SDK. It works for Claude Enterprise organizations without HIPAA readiness enabled.

1. Ask your organization's primary owner to create an Enterprise Admin API key in claude.ai with the `read:academy` scope. An existing key can't be upgraded with this scope, and the new key sees only the organization where it was created.
2. Keep the key in a secrets manager, because whoever holds it can read members' email addresses and course records. The code below reads it from the `ANTHROPIC_API_KEY` environment variable.
3. Update to the latest SDK. The same applies if you call the endpoint with the `ant` CLI.
4. Run the request:

```python
client = anthropic.Anthropic()

enrollments = client.organization.academy.enrollments.list(
    order_by="updated_at", order="asc", limit=1000
)

for enrollment in enrollments:
    if enrollment.actor.type == "user_actor":
        print(
            f"{enrollment.actor.user_id}: {enrollment.course_id} "
            f"({enrollment.status.type}, {enrollment.updated_at.isoformat()})"
        )
```

Sorting ascending on `updated_at` puts the enrollment that changed longest ago first. That ordering lets a later run pick up at the last enrollment this run read.

The `limit=1000` argument does not cap the result at 1000 enrollments. It sets how many arrive per page, and the `for` loop requests further pages by itself as it needs them.